A request that you pay for yourself can still be counted against the customer who caused it. In the Linked billing beta on the Claude API, your back end sends every request for a customer as your operator service account, so something else has to say which customer it concerns. That is the customer's user profile ID: the request counts in that profile's usage, regardless of the payer. Pass the ID through the SDK's user profile parameter, and the SDK writes it into the `anthropic-user-profile-id` header for you.